The canva-creator skill in Anthropic's small-business plugin protects the owner's Canva quota by generating one calendar row at a time. The candidate designs within a row fire in parallel, but rows run sequentially with a 30-second gap. On the second quota error, Claude pauses and asks the owner how to proceed rather than looping on retries. When a single candidate fails, only that candidate is retried and the whole row is never regenerated.